OAuth 2.1 Section 5.2 supplies the guidelines that a Model Context Protocol (MCP) server uses to validate inbound access tokens. Under the MCP authorization specification dated 2026-07-28, following those guidelines is a MUST. The requirement sits alongside the rule that a server validates each access token before processing the request and confirms that the token was issued specifically for it.